**Planning how many event receivers to register**

A team that wants separate receivers for encryption key events and storage events has a fixed number of slots to spend. Retired receivers that are merely switched off keep their slots, because Anthropic includes disabled ones in the total. The cap is 32 organization webhook endpoints per organization, under the Claude API's beta webhooks feature (beta header `webhooks-2026-10-07`).